**Design note: the question set for an assistant built on Claude**

**Purpose.** We need an eval, meaning a repeatable set of test questions with a score, for a product-support assistant that runs on Claude. The choices here apply the rules of thumb in the Claude Cookbook recipe "Building evals" (March 3, 2024).

**Decision 1: questions come from our own task.** An eval should be specific to the task whenever that is possible. Ours will use the kinds of questions that customers ask the assistant. We will aim for a distribution that approximates real life in two respects: which questions come up, and how difficult they are. If setup questions dominate real traffic and hard troubleshooting cases are rarer, the eval will be weighted the same way.

**Decision 2: more questions, less polish.** One proposal was to hand-craft a very small number of excellent questions. We are declining it. The general preference is for a higher volume of lower-quality questions over a very low volume of high-quality ones, so effort goes into growing the set before it goes into refining individual items.

**Decision 3: shape questions for automatic grading.** Each question gets a design pass to see whether its grading can be automated. Reformatting as multiple choice is a common way to do this. A question such as "Which settings page controls notifications?" can become a pick among several options. The limit is fidelity: the question must remain true to the task. Where a multiple-choice version would stop testing what the assistant really does, such as writing a helpful explanation, we keep the question open-ended and look for another structure that allows automated grading.